An office manager's task stalled when a call to a calendar tool was stopped, even though IT had marked the tool `"allow"` in `toolPolicy`, the per-tool approval setting for managed MCP servers in Claude Desktop on 3P (third-party). A colleague's scheduled run used the same tool with nothing in the way, which made the behavior look random.

The permission mode explains the difference. In Auto mode in the Claude tab, a safety classifier still reviews calls to a tool set to `"allow"`, and it can block them. The colleague's run had been switched to Manual by Claude Desktop, which happens, for example, when the task's model doesn't support Auto mode. In a task or scheduled run switched that way, `"allow"` still applies and no classifier review takes place. IT should therefore check the mode first when an allowed tool gets stopped.